Should the secret that unlocks model calls be copied into worker containers or application configuration when you self-host Claude Managed Agents? There is no need to. Model calls to the inference provider come from the server, so the server is the component that holds the secret for them. Workers, which run the agent's shell and file tools, can do without it, and so can your own code and scripts. That server-held secret is called the inference credential.